**Briefing: Anthropic's webinar for security leaders deploying Claude**

"Enterprise Readiness: A CISO's Guide to Deploying Claude" is an Anthropic webinar that can be watched on demand. CISO stands for chief information security officer. Two Anthropic staff walk through what a successful enterprise rollout of Claude looks like: Dor Fledel, listed as Product at Anthropic, and Belinda Neal, Managing Director for Financial Services at Anthropic. Isaac Payne, of Enterprise & Solutions Marketing at Anthropic, is also a featured speaker.

**Audience.** The session addresses organizations at two stages. Some are standing up Claude Enterprise for the first time, while others already use chat and are expanding into Claude Code and agentic workflows.

**Anthropic's position.** The webinar's description opens with the claim that "The best security teams don't block AI." Anthropic argues that such teams lead the rollout instead, and that they do so with full visibility into three things: who uses AI, what data it touches, and what agents can do.

**Deployment.** One topic is the choice of deployment model. An organization can use Claude directly from Anthropic or through its cloud provider, and the webinar covers the trade-offs between those routes. It looks at how each one affects data handling, identity, and which controls the organization owns.

**Controls.** The webinar groups the controls that matter in Claude Enterprise into four families: identity and access, data governance, audit logging, and admin policy. Its coverage extends to what's new among these controls and to how the security tools an organization already runs can plug in.